# Decision guide: which Claude Enterprise admin area fits the task?

Custom roles on Claude Enterprise plans can give members whose role is set to "Custom" either "Can view" or "Can manage" access to an administrative area. Start from the task and pick the matching area and level on the Permissions tab of the role editor.

**Money and seats: Billing.** Choose View for someone who looks at plan details, seat counts, invoices, billing addresses, and usage spend. Choose Manage if they change seats, update payment methods, edit billing addresses, or configure spend limits and extra usage.

**People: User Management.** View opens the Members page in read-only form. Manage is needed to invite members, change member roles, remove members, and handle pending invitations.

**Data settings: Privacy.** With View, a member sees data retention settings, export configuration, sharing settings, geolocation settings, and the US-only inference setting. Editing retention periods, running data exports, changing sharing settings, and configuring geolocation and US-only inference require Manage.

**Shared tools: Libraries.** View shows organization plugins and skills, marketplaces, publish requests, and connectors. Manage lets the member add, edit, and remove organization-shared skills, plugins, and connectors, and it also includes directory management.

**Sign-in, groups, and roles: Identity & Access.** View covers single sign-on (SSO) and SAML configuration, verified domains, domain memberships, the IP allowlist, session settings, group definitions, role definitions, and provisioning settings. Manage allows editing SSO, the IP allowlist, and session settings, managing domains, creating and editing groups and roles, and configuring provisioning. Members with this Manage level can expand their own access, so reserve it for trusted security and IT administrators.

Two tasks are easy to confuse. Changing which role a member holds belongs to User Management, while editing what a role contains belongs to Identity & Access.